Yesterday's research run produced an odd report, and Sam, a backend developer, has already closed the terminal. He wants to reread the conversation and see which tools were used.

Sam was running the Multi-Agent Research System, the Python `research-agent` demo in the `anthropics/claude-agent-sdk-demos` repository, which writes logs to a session folder named with a date and time pattern:

```
logs/
└── session_YYYYMMDD_HHMMSS/
    ├── transcript.txt
    └── tool_calls.jsonl
```

The two files serve different readers. `transcript.txt` is the human-readable conversation, so it suits Sam's first look at what happened. `tool_calls.jsonl` is a structured log of tool usage, with JSON entries that a script can process. Sam finds the folder under `logs/` for yesterday's session and opens the transcript. The research outputs themselves are kept apart from the logs, under `files/`.